**Doesn't removing a key from EFS settings mean Anthropic is finished with it? I was about to disable ours in Cloud KMS.**

Leave it enabled. For Enterprise Frontier Safeguards (EFS), the beta feature on Google Cloud's Agent Platform, changing a setting doesn't end Anthropic's need for the old resource. Anthropic still needs it for the data that was already stored. The rule covers Cloud KMS keys and Cloud Storage buckets alike, and it applies whether you replaced, removed or turned off the setting. Two things must survive the change: the resource has to keep working in Google Cloud, and the access that you granted on it has to remain. To learn when you can let it go, retrieve the project's data controls and keep the key until the `expires_at` time shown under `retired_keys`.